Anthropic's price for customer-owned storage, the Enterprise Frontier Safeguards (EFS, beta) feature that keeps workspace data in a bucket in the customer's cloud account, is nothing. Costs still arise on the cloud side. The customer's cloud provider bills for storage, for reads, for writes, and for key operations, and it adds any network transfer that applies.